Priya handles communications at a dental practice. The appointment reminder email has wording the dentists already signed off on, links to the booking page and the practice's colors and logo. She only wants the layout tidied up, and she worries that a redesign will quietly rewrite the approved sentences or drop a link.

For changes of this sort, the Email Template Design – Automations.app plugin in the Claude marketplace includes a skill called edit-reusable-email-template. The listing says it revises an existing HTML email template or an owned mockup while preserving approved copy, links, brand and reusable blocks. Priya's reminder is an existing HTML template, so it qualifies. If she had only a design mockup, the skill applies to one she owns. The signed-off text, booking links and branding are the things it is described as keeping intact.